**Claim Chart Builder and Docket Watcher**

The Claim Chart Builder is an agent in the `litigation-legal` plugin of Anthropic's Claude for Legal repository. It builds an element-by-element claim chart, either for a patent or for a civil cause of action, and it runs with:

```
/litigation-legal:claim-chart
```

The Docket Watcher, from the same plugin, is a scheduled agent. It monitors court dockets for filings and deadlines.